Organizations that reach Claude through their own gateway, or through Amazon Bedrock, Google Cloud Vertex AI, or Microsoft Foundry, gained a way to manage Anthropic's add-ins for Excel, PowerPoint, Word, and Outlook. Anthropic announced the option on December 16, 2026 and marked it as beta. The tool these customers use for it is the Enterprise Admin Console.